**Matching a sign-in experience to its deployment**

People can use Claude Desktop on third-party (3P) without any Claude account when the app runs on the organization's cloud provider or gateway and gets its configuration from MDM, a local file, or a bootstrap server. Signing in with a Claude account to get settings is how the Enterprise Admin Console deployment works. The option of a Claude Console sign-in belongs to the Claude API deployment. A Claude for Government account is what users sign in with in a Claude for Government deployment.